Rulebook amendment A2.1 from Run 1 of the Claude Code Migration Kit says to reproduce upstream defects bug-for-bug, mark them BUG(port), and fix them only after parity. It arose when the quarantined native translator independently found 2 behaviors in the upstream Python toml library that were classified as defects for porting purposes: invalid TOML emitted near control characters, and a crash on a leading control character. The run notes list both as upstream issue candidates.